**Does the model lineup for batches shrink on AWS or Google Cloud?**

*Fairly new to this. If I reach Claude through a cloud provider's offering, do I get bulk processing with fewer models than on the Claude API?*

The coverage is identical across three platforms: the Claude API, Claude Platform on AWS and Claude Models on Google Cloud (Anthropic managed). On each one, batch processing is stable and available for Messages API requests with all models.

Batch processing refers to the Message Batches API, where you submit many requests together, let them run asynchronously and retrieve the results when processing ends. One exclusion to remember when planning is that Managed Agents cannot use batch processing.